Inline comments on specific lines, together with reviews of higher quality that give more actionable feedback, were improvements Anthropic planned for the Claude Code GitHub Action while it was in beta. The action analyzes PR changes and suggests improvements, and these two goals concerned how it does so. Its roadmap to `v1.0` grouped both under a single heading, "Better code review behavior".